Can an administrator rerun the setup step of an MCP tunnel in Claude Enterprise, or withdraw a certificate authority (CA) that sits unused? Both are possible. The `setup` component of the deployed tunnel stack can be run again, and a CA that is not in use can be revoked. Claude Enterprise's MCP tunnels reference groups these two operations under the heading Setup repairs.